Scripts left open by an error need a deliberate step to end them in Claude Managed Agents (beta) sessions that use async tools. You might notice them because the status is still `running` although `session.error` appeared on the stream. You might also face them after the Messages API refuses async tools for your organization or for the thread's model, and then they should be ended before a replacement session is created. In both situations, the step is to interrupt the agent.